After inserting `->raw` into a working Claude call, the maintainer of a PHP plant-nursery stock assistant left the arguments as they were, in the `model: ...`, `maxTokens: ...` style. The call that was supposed to expose response headers is now written in the wrong shape.

In the Claude API PHP SDK, `->raw` is the route to the HTTP response, and its methods don't accept named arguments. Each takes a single array. The keys stay the usual camelCase names, so the conversion is mechanical: `maxTokens: 1024` becomes `'maxTokens' => 1024`, and the whole set goes inside square brackets.

```php
$response = $client->messages->raw->create([
    'model' => 'claude-opus-5-6',
    'maxTokens' => 1024,
    'messages' => [['role' => 'user', 'content' => 'Hello']],
]);
$message = $response->parse();
```

The last line turns the HTTP response into the message that the assistant was already using.